**Finding out about managed settings and organization instructions without their text**

Anyone hoping to read an organization's Claude Code managed settings, or the instructions it has saved for Claude to apply to every member, will not get either text from the Claude Compliance API's effective settings call, `GET /v1/compliance/organizations/{organization_id}/settings`. The call reveals only which version number the "Managed settings" have and whether any "Organization instructions" have been saved. The version is the integer `claude_code_managed_settings_version`, and the true-or-false answer about instructions is `organization_instructions_configured`.